A team that wants its nightly triage agent to go quiet over a holiday week needs a stop it can reverse. In Claude Managed Agents (beta header `managed-agents-2026-04-01`), that job is a scheduled deployment, and the Python SDK suspends it with `client.beta.deployments.pause(id)` and resumes it with `client.beta.deployments.unpause(id)`. The wrong choice for this situation is the terminal operation, which halts the schedule and leaves the deployment unmodifiable afterward. That operation is archive: `client.beta.deployments.archive(id)`, or `POST /v1/deployments/{deployment_id}/archive`.